**Our audit of a Claude Tag Bundle shows a block on `uploads.example.com`. Does that settle it for channels whose sandbox we host ourselves?**

It doesn't settle it. Domain entries, the allow and block rules in a Bundle, work only through Agent Proxy, the network layer of Claude Tag. When Claude runs something like `curl`, Agent Proxy checks the request against the entries and lets it through or refuses it. The environment is the sandbox that Claude works in, and a self-hosted one might bypass Agent Proxy. Traffic that skips the proxy might not be governed by your entries at all, whether they allow or block. Domain entries are managed with the Claude Tag API, which is in beta and available to Claude Enterprise organizations only.